Three kinds of machines sit under one platform engineer's care: a few physical servers whose services run under systemd, some applications in containers, and a cluster for the newer workloads. He wants the same security software on all of them and would like one helper that works from his command line in every case.

The CrowdSec skill for Claude, listed in the Claude marketplace, fits this mix. It lets a user install, configure, manage and debug the CrowdSec Security Engine directly from the terminal, and it covers bare-metal/systemd, Docker and Kubernetes environments. His physical servers fall under bare-metal/systemd, his containers under Docker, and his cluster under Kubernetes.

He states each request in natural language. For the cluster, one of the listing's example prompts applies directly: "Enroll my Kubernetes cluster in the CrowdSec Console".